**System prompt specificity in the Agent SDK workshop**

The system prompt is what Anthropic's Python Agent SDK workshop (anthropics/agent-sdk-workshop) advises adjusting when everything runs but the output quality is bad. The general advice is to be more specific. "Be helpful" is too vague. An actionable instruction spells out the steps: "When given a ticket, first look up the customer, then search the KB, then draft a response".